# Connectors in Claude for Government: what they are and whom they reach

In Claude for Government, a **connector** links Claude to an external service. The service, whether the agency built it or a vendor supplies it, runs a Model Context Protocol (MCP) server. MCP is a standard way for a service to publish a set of tools that Claude can call. A tenant administrator or organization owner adds the server once, and Claude for Government delivers it to the selected products. This is how Claude Desktop and other Claude products reach agency systems such as an internal search service or a ticketing tool.

Connectors are managed under **Settings > Config**. The **Connectors** card, listed under **Integrations**, shows the existing ones, and **Add connector** creates a new one.

## Audience

A connector's audience depends on whose settings are being edited at the moment it is added. There are three possibilities:

- everyone in the tenant
- everyone in an organization
- the members of one directory group

Whichever applies, the connector goes only to the products the administrator selects, and it carries the tool policy the administrator sets, meaning the choice of which of the server's tools members can use.

## Two qualifications

Group membership does not guarantee delivery. Each person receives the settings of only one group, and connectors are part of those settings, so a connector added for a group can miss some of that group's members.

Names also matter across levels. If the same connector name exists at more than one level, a member gets just one entry: the one from the most specific level that applies to them. Nothing is merged. The winning entry replaces the others entirely, including the address, authentication, products, and tool policy.